# Style guide for memory and instruction files read by Claude Fable 5.2

Whatever an agent writes into memory, notes or instruction files in one session can steer later sessions. Cautious lines tend to accumulate there. Claude Fable 5.2 follows such lines closely, and the result can be approval requests that nobody needs. Anthropic's early testing saw this mostly when several agents worked together. If your agents show this pattern, take the outdated instructions out of their context using the conventions below.

**Retire notes when their reason is gone.** A memory entry such as "never retry" keeps shaping the behavior of Claude Fable 5.2 after it has stopped being relevant. Delete it at that point.

**Enumerate what needs no sign-off.** Asking the model to act more freely is too vague. Name the routine steps instead:

```text
You may do these without approval: run the linter, regenerate documentation, open a draft pull request.
```

**Justify every stopping condition.** A validation step worded as "stop and review at the first error" can block autonomous work. Remove the conditions you don't need and narrow the rest to the cases that call for a pause.

**Reserve "never" for rules with no exceptions.** Claude Fable 5.2 reads the word as absolute. Where the model should remain responsible for an action, spell out the exception:

| Intent | Wording |
|---|---|
| Deletion is ruled out entirely | "never delete files" |
| Deletion happens once someone agrees | "ask for approval before deleting files" |

**Keep your own gate.** Trimming these files does not replace the confirmation step that your application applies to risky or irreversible actions. That step stays.

Apply these edits to new conversations only. On Claude Fable 5.2, resuming a stored conversation after changing `system`, `tools` or an earlier message can fail the prefix check and return a 400 error.